**Q: We haven't hooked up our firm's document store yet. I'm guessing the alts brief still gets written without it?**

Yes. Document search is additive in the alts-brief skill of Anthropic's Claude for Financial Advisors plugin. If the firm's document store is connected, Claude offers to search it for the household's fund documents: capital call notices, subscription agreements, K-1s and quarterly letters. These often carry terms and dates that the platforms don't expose. If no document store is connected, or a search finds nothing, the skill says so in one line and continues. Its instruction is never to block or delay the brief on document search.